**Spend limit vs. rate limit on the Claude API: difference? And who controls them?**

They measure different things. A spend limit sets the maximum cost an organization can incur for Claude API usage in a month. A rate limit sets the maximum number of API requests the organization can make over a defined period of time. As for control, there are two layers. The service-configured limits are enforced by the API at the organization level. In addition, the organization can set user-configurable limits for its own workspaces, for example on a workspace used for experiments.